**Q: Back in the Claude 3 days my teammate sent a dozen pictures to Claude in one go from a script, while I couldn't attach that many on claude.ai. Wasn't the limit the same everywhere?**

It wasn't. The two interfaces had separate image limits. As of July 2, 2024, when the Claude Cookbook's retrieval augmented generation guide was published for older Claude 3 models, the Claude API allowed up to 20 images per request, while the claude.ai interface had a lower limit of 5 images per turn. A dozen images fit within one API request but went over the claude.ai cap for a single turn. Treat both numbers as the July 2024 limits.